The Meeting SDK Bot (Linux) guide in the partner-built Zoom plugin lists three typical outputs for the raw media a bot captures, since saving a recording is left to the developer. PCM audio goes to a WAV/FLAC encoder or a streaming transcription pipeline. YUV420 video goes to an FFmpeg transcode to MP4 or a frame-by-frame computer-vision (CV) pipeline. A mixed bot pipeline does raw capture first and post-processes after leaving the meeting.